Repeated MCP API calls to the MCP resource server, each carrying the MCP access token and each answered with an MCP response containing data, make up the last stage of an enterprise authorization flow in the Model Context Protocol. The MCP client reaches this stage after the MCP authorization server has given it the access token. The flow is the one in SEP-990, created on 2025-06-04 and now a Final record that later protocol changes do not update.